**Building a tool-calling Claude application billed through Google Cloud**

A team that defines its own tools for Claude can use them, async tools included, while Google Cloud handles access and billing. Tool use can be forced, parallel or programmatic. The team can also use strict tool use and typed structured output helpers, both listed under structured outputs, and either pre-built Agent Skills or its own custom Skills. If it wants the MCP connector, client-side MCP helpers or the tool runner, it is adopting beta features. This is the tool-use support of the Messages API on Claude Models on Google Cloud (Anthropic managed).